An agricultural co-op's developer notices two claude.ai projects about grain pricing: one archived, one live, with different IDs. She suspects that a member duplicated the project by mistake and wonders which ID her labeling tool can send.

An upgrade produces this pattern. It archives the classic project and creates the upgraded project, a separate project in the new projects experience with its own ID. An archived classic project might therefore be one that was upgraded.

The project tag endpoints (beta, header `ce-project-tags-2026-10-09`) accept either ID. The choice still matters. New work runs in the upgraded project, and a tag set with the classic ID after the upgrade stays on the classic project. To label what the co-op does from now on, her tool uses the upgraded project's ID.